**Q: The block test on our Claude for Government tenant restriction passed. How do I check that legitimate users still get through?**

Change the proxy's allowlist, the value of the `Anthropic-Allowed-Tenant-Ids` header it injects, from the test ID to your real tenant ID. Then repeat the request through the proxy, and it should succeed. Route the test through the appliance, because traffic that bypasses it carries no header and is unrestricted, which would prove nothing about your rule. Use valid credentials for your tenant, since the header only narrows access and never grants it. If you lack your tenant ID, Anthropic provides it during onboarding, and Anthropic support can supply it on request.